Postdocs, graduate students, and researchers get discounted Claude seats when their principal investigator (PI), or someone in an equivalent role, adds them to the group's Claude Team plan for scientists. That person applies and has their PI status checked during sign-up before adding anyone. Qualifying applicants work at an accredited university or a nonprofit research institute, in engineering, computer science, mathematics, the natural sciences, or a related field.